**Sign-up with Claude** is the column to check after submitting a connector for the **Continue with Claude** dialog box (Signing in with Claude beta), because Anthropic doesn't email the result. In the connector's row in the Claude Console it reads **Test link only**, **In review**, **Live** or **Not approved**. **Test link only** means that the dialog box appears only on the test page. An approved connector keeps that status until Anthropic turns the dialog box on, so don't submit it again. Anthropic support can tell you whether it was approved.